Sometimes one review is all a GitHub pull request needs at the moment: the repository's Code Review mode is **Manual**, or it uses another mode and you want Claude to look again immediately. Code Review, the managed service where Claude reviews pull requests, handles this with a top-level comment that starts exactly one review and creates no subscription to reviews on later pushes. Two identical spellings exist, `@claude review once` and the shorter `@claude review`.